Mei is a data analyst who writes Python comfortably but has never made an agent. She wants one that looks things up online and reads files, and she doesn't know where to begin.

Her starting point is Notebook 00, the Research Agent, in the Claude Cookbook's agent SDK tutorial series (as of September 12, 2025), which uses the `claude_agent_sdk` Python package. It covers three things. The first is the core of the SDK, taught through `query()` and `ClaudeSDKClient`. The second is basic tool usage, with the WebSearch and Read tools. The third is simple agent loops and conversation management. These match what Mei wants to build, and `ClaudeSDKClient` appears again in the later Observability Agent notebook. The full implementation is in the `research_agent/` directory, where she can study the finished agent.